The CDK-first phase flow is the build order followed by the autonomous coding agent in anthropics/riv2025-long-horizon-coding-agent-demo, Anthropic's archived GitHub repository from the AWS re:Invent 2025 demo. According to the repository's ONBOARDING.md, Phase 1 sets up the monorepo, the shared Zod schemas and `tests.json`, the file that tracks which tests pass or fail. In Phase 2a the agent writes the AWS CDK stack along with stub Lambda handlers. It then commits and pushes that work, and the push triggers the `deploy-infrastructure.yml` GitHub Actions workflow.